**Finding IDs after a request covers too many organizations**

When a Claude for Government tenant usage key request fails with `too_many_organizations` (status 400, more than 500 organizations covered), the next attempt needs up to 100 organization IDs in `organization_ids[]`. Tenant usage keys are the beta keys that read usage and estimated cost through the Analytics API. An administrator can look up the ID of any active organization in the tenant admin portal, on the **Organizations** page.